An events company asks Mateo to extend its Zoom transcript tool to large online seminars. He looks for a webinar-specific identifier in Zoom's notification and finds nothing, so his lookup comes back empty.

The RTMS lifecycle guide in the Zoom plugin for Claude warns about this. In RTMS, Zoom's flow for streaming live media to a server, webinar payloads identify the webinar with `meeting_uuid`, not `webinar_uuid`. It is the same field that meetings use. Video SDK payloads differ: they use `session_id` instead of `meeting_uuid`, alongside `rtms_stream_id`, `server_urls` and `signature`.

```json
{
  "event": "session.rtms_started",
  "payload": {
    "account_id": "abc123",
    "object": {
      "session_id": "SessionABC...",
      "rtms_stream_id": "stream123==",
      "server_urls": "wss://rtms-sjc1.zoom.us/...",
      "signature": "pre_computed_signature"
    }
  }
}
```

Mateo reads `meeting_uuid` for both meetings and webinars, and `session_id` only for Video SDK sessions.